A student writing his first agent for a Claude Code plugin has three sentences of instructions and wonders whether that is enough, or how much more he needs before it is worth trying.

The length guidelines in plugin-dev's system prompt design guide set a floor. A minimum viable agent has a system prompt, the instructions that define its job, of about 500 words. Four parts make up that minimum: a role description, 3 core responsibilities, a 5-step process and an output format.

Three sentences fall well short of that. He starts with a line in the guide's form, "You are [specific role] specializing in [specific domain].", lists three responsibilities, numbers five process steps and describes the shape of the result. Larger agents in the same guide run to about 1,000-2,000 words or more, but roughly 500 words with these four parts is the starting point.